**Q: We keep our Claude Code slash commands in a repo, and I heard the suggested CI setup fails the build over leftover TODOs. True?**

True. The testing-strategies reference in the plugin-dev plugin's command-development skill gives a GitHub Actions workflow, `.github/workflows/test-commands.yml`, for continuous testing. It triggers on `push` and `pull_request` and runs on `ubuntu-latest`. One step runs `validate-command.sh` (structure) on every `.claude/commands/*.md` file, and another runs `validate-frontmatter.sh` (frontmatter) on the same files. The final step is the TODO check:

```yaml
      - name: Check for TODOs
        run: |
          if grep -r "TODO" .claude/commands/; then
            echo "ERROR: TODOs found in commands"
            exit 1
          fi
```